**How `path_prefix` matches in List Memories (Amazon Bedrock)**

The `path_prefix` query parameter, which filters memories by path in the List Memories endpoint of the Claude API beta on Amazon Bedrock, follows two rules. Its value must end with `/`, and it matches whole path segments, meaning the parts between slashes. A prefix of `/notes/` therefore matches the memory at `/notes/todo.md` and does not match `/notes-archive/todo.md`.